First-customer verification in Enterprise Frontier Safeguards (EFS) on Claude Platform holds back real requests until the setup is shown to work. For a platform that holds the bucket, there are two conditions. New objects must appear in the bucket under `slab/` or `safeguards-data/slab/`, and 10 minutes must go by after the first of them shows up. Only after both does the platform send real traffic for that customer.